The unfiltered workspace list works as a probe in the Claude Tag API (a beta for Claude Enterprise organizations). After a `404` that has no error code, request it with the key and headers of the failed call. Because it names no resource, its status isolates the cause:

- `200`: an ID in the failed request's path, body, or query wasn't found or isn't your organization's. An Enterprise Grid workspace that isn't set up yet also gives `404`.
- `404`: the header `anthropic-beta: experimental-claude-tag-2026-10-21` is missing, or the API isn't enabled for the organization.
- Anything else: fix that error first.